The Executive Summary is the opening part of a report built by the performance-report skill in Anthropic's Marketing plugin. It has three elements. The first is an overview of performance in the period, 2-3 sentences long. The second is a headline metric shown with its trend direction, meaning up, down or flat compared with the prior period. The third pairs one key win with one area of concern.